# Signaling socket versus media socket in Zoom RTMS

A Zoom RTMS client holds two WebSockets open, and they carry different traffic. This comparison follows the RTMS lifecycle guide in the partner-built Zoom plugin of anthropics/knowledge-work-plugins.

**The signaling socket sets up and controls the stream.** Its handshake response, `msg_type: 2`, leads to the second socket: a `status_code` of 0 means the media URL can be taken from `msg.media_server.server_urls.all`, while a nonzero status means the handshake did not succeed. In single-individual-video mode, signaling also announces camera availability, with `event_type` 8 (PARTICIPANT_VIDEO_ON) and `event_type` 9 (PARTICIPANT_VIDEO_OFF), each listing `participants` by `user_id`. The guide tracks those IDs in a Set to know which videos can be subscribed to at the moment. The request that picks one of them, VIDEO_SUBSCRIPTION_REQ (`msg_type: 28`, with `user_id`, `subscribe: true` and `timestamp`), is also sent over signaling. A single participant stream can be active at once, so the latest successful subscription displaces the earlier one. Finally, the guide attaches its `close` listener to the signaling socket, logging the code and reason, and marks that listener as the place for reconnection logic when it is needed.

**The media socket carries the content.** Five message types arrive there:

| `msg_type` | Content |
|---|---|
| 14 | Audio |
| 15 | Video |
| 16 | Screen share |
| 17 | Transcript |
| 18 | Chat |

**Both sockets share one duty.** Each delivers keep-alive requests as `msg_type: 12`. The client answers on whichever socket asked, sending `msg_type: 13` with the same `timestamp` it received.